Priya manages inventory planning for a furniture retailer. Her company keeps its sales history in a lakehouse run through Dremio, and she would like to ask Claude about that data instead of waiting for an analyst to pull a report.

The Claude marketplace has a listing for this, called Dremio Cloud. Its stated purpose is to "Analyze and get insights from your lakehouse data." It is built on a server that Dremio provides for the Model Context Protocol (MCP). According to Dremio, that server allows AI agents to securely access, query and reason over enterprise lakehouse data.

To start, Priya opens the Dremio Cloud page at claude.com/marketplace/plugins/dremio-cloud and selects "Add to Claude," which opens in a new tab.